To report both how widespread a problem is and why it occurs, a research synthesis can join a number and an explanation in one statement. The pattern gives the percentage of surveyed users who report difficulty with some X, labeled as survey evidence, and then adds that interviews reveal the cause to be some Y, labeled as a qualitative finding. Presenting combined evidence in this way is one of the integration strategies in synthesize-research, the user research skill of Anthropic's product-management plugin.